A backend that handles live Zoom media does not begin working with a stream on its own schedule. It waits until a start webhook event arrives, such as `webinar.rtms_started` for a webinar or `session.rtms_started` for a Video SDK session, and stream handling follows from that event. The partner-built Zoom plugin's `zoom-rtms` skill calls this processing event-triggered, and it is how Zoom Realtime Media Streams (RTMS) works.